**Fields of a session object returned by List Sessions**

A `BetaManagedAgentsSession` object in the `data` array of List Sessions (`GET /v1/sessions`, Claude API Managed Agents beta) describes one session. An example object includes `id`, `type`, `agent`, `status`, `title`, `environment_id`, `deployment_id`, `resources`, `vault_ids`, `metadata`, `budget`, `async_tools`, `outcome_evaluations`, `stats`, `usage`, `created_at`, `updated_at` and `archived_at`. Its `type` is `"session"`, and its `id` begins with `sesn_`. A few of the fields look like this:

```json
{
  "id": "sesn_011CZkZAtmR3yMPDzynEDxu7",
  "type": "session",
  "status": "idle",
  "title": "Order #1234 inquiry",
  "archived_at": null
}
```